Preparing a meetup talk about her astronomy-club research agent, a developer wants one slide on how the underlying model was tested for safety before release. She has been stitching it together from blog posts and forum threads about Claude Fable 5.2 (`claude-fable-5-2`).

Anthropic publishes that material itself in a system card, the document containing the safety evaluations and deployment decisions for the model. The card for Claude Fable 5.2 is a shared one: it also covers Claude Mythos 5.2, which offers the same capabilities only to organizations verified through Anthropic's verification programs, such as the Cyber Verification Program.

She can cite the card directly at `https://www.anthropic.com/document/claude-fable-5-2-mythos-5-2-system-card`. Seeing two model names on it is expected, and it is the right document for an agent that runs on Claude Fable 5.2.